Students on a chess-coaching site talk through whole tournaments in one long conversation, and the developer maintains his own routine that summarizes old turns. He would like to delete it when the site moves to Claude Mythos 5.2 on Amazon Bedrock.

The Claude feature aimed at shrinking a long history is compaction, and it is in beta on Bedrock in general. For this model, though, the general status isn't enough. Anthropic's docs list neither Claude Mythos 5.2 nor Claude Fable 5.2 on Bedrock, where both run only on `bedrock-runtime`, for on-demand compaction, background compaction or keep-tail compaction. The tool runner compaction helper isn't listed for them either.

A Bedrock integration with either model shouldn't depend on any of these. The safe plan is to keep the home-made summarizer, or to look at the first-party Claude API, where compaction is also in beta.